The `worker` container of each sandbox pod is watched by `cma-dispatcher` (anthropics/anthropic-cli). When it exits after the handoff of the work item, seen as a restart or a terminated state, the dispatcher asks the CMA API about the session. For a session that is ended or gone, the claim is deleted together with its Sandbox, pod and volume. For any other session, the claim is stamped `anthropic.com/last-active` and the Sandbox is suspended, which deletes the pod and keeps the volume.